**A matter from opening to archive in Claude for Legal's litigation-legal plugin**

The litigation-legal plugin in Anthropic's Claude for Legal repository has commands for each stage of a matter. The order below is illustrative, and everything the plugin produces is a draft for attorney review.

1. **Setup.** `/litigation-legal:cold-start-interview` covers risk, landscape and house brief style.
2. **Opening.** `/litigation-legal:matter-intake` takes in the new matter and writes matter.md and its history.
3. **Holds and subpoenas.** `/litigation-legal:legal-hold` can issue, refresh, release or report on legal holds. When a subpoena arrives, `/litigation-legal:subpoena-triage` addresses scope, burden, privilege and plan.
4. **Building the case.** `/litigation-legal:chronology` builds or updates a chronology from sources and uploads. `/litigation-legal:claim-chart` produces an element chart for a patent or a civil cause of action.
5. **Depositions, privilege and briefing.** `/litigation-legal:deposition-prep` ties a deposition outline to case theory, `/litigation-legal:privilege-log-review` makes a first pass over a privilege log and adds flags, and `/litigation-legal:brief-section-drafter` drafts a brief section in house style.
6. **Throughout.** Each dated event is appended to the matter's history with `/litigation-legal:matter-update`, and `/litigation-legal:matter-briefing` gives a deep briefing on one matter for a call. `/litigation-legal:oc-status` handles weekly status-request emails to outside counsel. The scheduled docket-watcher agent monitors court dockets for filings and deadlines. `/litigation-legal:portfolio-status` rolls up risk, deadlines and stale matters across the portfolio.
7. **Closing.** `/litigation-legal:matter-close` archives the matter and retains the record.